`save_ai_conversation_feedback` is the TRES MCP tool that the `tres-request-skill-update` skill of the TRES Finance plugin for Claude Code calls in Step 5 to submit feedback. It is given six arguments: `headline`, `description`, `conversation`, `tags`, `agent_name` and `agent_email`. The last two come from git config, read with:

```bash
git config user.name && git config user.email
```

When git config is unavailable, the skill uses the system username for `agent_name` and leaves `agent_email` empty.